**Q: How do I get my MCP App to look like it belongs in Claude? Do I copy the colors by eye?**

You don't need to. MCP Apps, the interactive interfaces that appear in Claude's conversation, automatically receive style variables from the host client. They arrive as CSS custom properties, and you reference them to build an interface that feels native to Claude:

```css
.my-app {
  background: var(--color-background-primary);
  color: var(--color-text-primary);
  font-size: var(--font-text-md-size);
  line-height: var(--font-text-md-line-height);
}
```

Here the app container takes its background, text color, font size, and line height from the host. The variables include tokens for color, typography, radius, border width, and shadows.